`kubectl apply` installs of a Claude Enterprise MCP tunnel stack, Kustomize included, borrow the Helm removal instructions wherever they have none of their own. The stop commands end at the wait, without `helm uninstall` or the `&&` that precedes it:

```bash
kubectl -n mcp-tunnel scale deployment/mcp-tunnel --replicas=0
kubectl -n mcp-tunnel wait --for=delete pod --timeout=330s \
  -l app.kubernetes.io/instance=mcp-tunnel,app.kubernetes.io/component=gateway
```

After the pods have disappeared, delete the resources in this install's manifests from the cluster to finish.